An empty string in the Go SDK's `WorkflowRunID` field means a newly created multiagent thread does not belong to a workflow run. The equivalent is `Optional.empty()` in Java, `nil` in Ruby, `None` in Python and `null` in the event itself. A thread that does belong to a run has that run's ID there instead. In Claude Managed Agents (beta), this field is `workflow_run_id`, delivered on `session.thread_created`.